**Memo: packages to approve on the internal mirror for Claude in Microsoft Foundry**

To the team that maintains the package allowlist: developers will call Claude in Microsoft Foundry with Anthropic's client SDKs. Foundry support is packaged differently per language, so the names below are grouped by what must be approved.

**A dedicated Foundry package.** TypeScript, C# and Go each install a Foundry-specific name.

```bash
npm install @anthropic-ai/foundry-sdk
dotnet add package Anthropic.Foundry
go get github.com/anthropics/anthropic-sdk-go/v2/foundry
```

**The general SDK only.** Python, Ruby and PHP install Anthropic's standard package, with no additional Foundry package. PHP's command adds Guzzle 7, so that needs approval as well.

```bash
pip install -U "anthropic"
bundle add anthropic
composer require "anthropic-ai/sdk" "guzzlehttp/guzzle:^7"
```

**Two artifacts.** Java takes the core SDK plus the Foundry artifact, both in group `com.anthropic`. Gradle syntax is shown; Maven builds use identical artifact IDs and the same version.

```kotlin
implementation("com.anthropic:anthropic-java:3.27.0")
implementation("com.anthropic:anthropic-java-foundry:3.27.0")
```

**One crate with a feature flag.** Rust gets Foundry support by enabling `foundry` on the `anthropic` crate. `tokio` is installed with it.

```bash
cargo add anthropic --features foundry
cargo add tokio --features macros,rt-multi-thread
```

**Extras for Microsoft Entra ID.** Projects that authenticate with Entra ID also pull in the Azure Identity library. Please approve `azure-identity` (Python), `@azure/identity` (TypeScript), `github.com/Azure/azure-sdk-for-go/sdk/azidentity` (Go), `com.azure:azure-identity` (Java, latest version on Maven Central), and the crates `anyhow`, `azure_core` and `azure_identity` (Rust).